A concert-alert app needs seat availability from venue sites. The developer's downloader returns nearly empty HTML, because the seat lists appear only after scripts run and a visitor chooses a date from a menu.

Two conditions point to the browser use tool on Claude Platform, and this task meets both. The tool is the right choice when a task stays inside webpages and means acting on them, and also when pages build their content with JavaScript. Picking a date is an action on a page, and the seat list is script-built content.

The developer adds `{"type": "browser_toolset_20260801"}` to `tools` in a Messages API request and runs a browser in the app's backend. Claude can then call `navigate` to open the venue page, `left_click` to choose the date, and `read_page` to read the elements shown. The app executes each of those calls.